The `crm-autopilot` skill in Anthropic's small-business plugin tells Claude to check the contact and deal counts first, in its Step 3, before trying to resolve records. A brand-new HubSpot portal returns zero contacts and zero deals, so every resolution step "fails" in a way that reads like a data problem. Left unchecked, the skill would start proposing contacts to create and deals to log against, and the owner's CRM would be seeded by a logging run instead of by their own setup.